**Backoff and retry on refresh errors?**

*We wrap every outbound call in exponential backoff. Any reason to exclude the Claude Linked billing token refresh?*

Exclude it. Retrying a failed refresh blindly is risky in two ways. Some retries end the customer's connection: a refresh token sent again more than 30 seconds after its first use does that, and you must link the customer again. And some failures mean you should pause refreshes for every customer, not only the one whose request failed.

Work out what kind of failure you got before you resend any token to `auth.claude.com`, and turn off automatic retries in your HTTP client and any proxy. Linked billing is a beta feature of Claude Platform OAuth.